A security specialist at a literacy nonprofit has been asked to send Claude invitations to the whole staff next week. He would rather find a mistake in the configuration himself than hear about it from forty coworkers, so he wants a way to check his work first.

"Claude IT Setup for Nonprofits," Anthropic's on-demand webinar, teaches administrators how to test and verify their setup before they invite the rest of the team. The tool for this is a checklist that lists every step together with its path in the admin console, so each item points to the place where the control is found. He can go through the checklist step by step, verify the setup, and send the invitations afterward. The webinar's stated aim is that an organization goes from "provisioned" to "configured and in use".